**One extra setup step for Rust developers**

Developers who automate Enterprise Frontier Safeguards (EFS, beta) customer-owned storage in Rust have a task that comes ahead of authentication. Storage requests go through the Admin API, and in the Anthropic Rust SDK the methods for that API have to be switched on. The switch is a Cargo feature named `admin`, enabled when the `anthropic` dependency is added to the project:

```bash
cargo add anthropic --features admin
```